**FAQ: why the Messages API rejects a Claude Fable 5.2 conversation that the Message Batches API accepts**

*The same conversation fails live but runs in a batch. What differs?*
Claude Fable 5.2 uses preserved thinking. When application code alters the system prompt, the tools, or an earlier message between requests, every thinking block after the altered point becomes invalid. The two APIs handle invalid blocks differently by default: the Messages API rejects the request, and the Message Batches API drops the blocks.

*Can the Messages API drop them as well?*
Yes, through a beta control. Send the `thinking-binding-controls-2026-08-01` header and set `thinking.block_binding.prefix_mismatch_behavior` to `"drop_block"`.

*Is dropping free?*
It can cost output tokens. In Anthropic's testing, Claude Fable 5.2 thought again and produced more output tokens when its earlier thinking was dropped on every turn. That setup is the worst case. The actual increase depends on how often your code edits earlier turns, so measure output tokens on your own tasks before you depend on `"drop_block"`.

*My code only edits history to make it shorter. Is there a way that avoids the error?*
There are two. Use context editing, or use compaction in a form that keeps no earlier turns after the summary.

*What rule should the rest of my code follow?*
Outside of compaction and context editing, treat the history as append-only: add new turns at the end and leave the existing ones as they are. The cache hit rate stays high that way, and none of Claude Fable 5.2's thinking is dropped.